**My Python relay just forwards Claude's stream events onward and never looks at the whole reply. Memory is tight. Which streaming call fits?**

Use `client.messages.create(..., stream=True)`. In the Anthropic Python SDK, that form returns only an iterable of the stream's events. It doesn't assemble a final message object, so it uses less memory.

```python
from anthropic import Anthropic

client = Anthropic()
stream = client.messages.create(
    max_tokens=1024,
    messages=[{"role": "user", "content": "Summarize photosynthesis."}],
    model="claude-opus-5-6",
    stream=True,
)
for event in stream:
    print(event.type)
```

The other option, `client.messages.stream(...)`, is a context manager that adds helpers such as text accumulation, SDK-specific events and the final message through `get_final_message()`. Switch to it if your relay later needs the complete message once streaming ends.